Sorting Claude Managed Agents (beta) sessions by their product settles how each one should start. A brief answer or a reply needs no graded goal. A single report, dataset, PR or other artifact does, and that holds when every incoming request becomes its own deliverable, as with a PR for each issue. Those sessions begin with `user.define_outcome`, the event that states the task and the rubric used to grade it.